**Mixing vendors in one conversation**

Some harnesses hand an occasional turn to a model from another provider and then continue with Claude Fable 5.1. The reasoning that Claude produced earlier is not invalidated by this, so long as the outside reply goes at the end of the history and everything before it is left alone. The reply must take the form of a normal assistant message, holding `text` and `tool_use` content and no `thinking` blocks. Added that way, it does not disturb the prefix check, the preserved-thinking test for changes ahead of a replayed block.